An engineering enablement lead has been asked to run a hands-on session on building agents. So far she has a slide deck and a few scripts borrowed from colleagues, and none of them fit together.

The anthropics/agent-sdk-workshop repository holds ready-made workshop materials for the Claude Agent SDK in Python (claude-agent-sdk-python). It comes in two parts. The guided demo in `01-guided-demo/` is a single agent whose switches attendees flip one at a time, which teaches the SDK's primitives by showing them at work. The breakouts in `02-breakouts/` supply pre-built tool and sub-agent libraries that attendees assemble into an agent for a use case they choose, which teaches composition and prompt engineering.

She can replace her borrowed scripts with these two folders and begin by verifying her own setup from the cloned repository:

```
./workshop check
```